**Three timers around an API request in the Python Agent SDK**

The Python Agent SDK (`claude-agent-sdk`) runs the Claude Code CLI as a subprocess, and that subprocess takes its API timeouts and stall detection from environment variables. An application supplies them as strings in the `env` field of `ClaudeAgentOptions`:

```python
from claude_agent_sdk import ClaudeAgentOptions

options = ClaudeAgentOptions(
    env={
        "API_TIMEOUT_MS": "120000",
        "CLAUDE_CODE_MAX_RETRIES": "2",
        "CLAUDE_ASYNC_AGENT_STALL_TIMEOUT_MS": "120000",
    },
)
```

Each timer covers a different stretch of the work.

*Before the headers.* `API_TIMEOUT_MS` is the number of milliseconds that one request attempt may wait for response headers. The default is `600000`, and the value governs the main loop and every subagent. Once headers arrive, this variable places no limit on how long the streaming response runs.

*After the headers.* The stream watchdog handles the case where headers have come back and the response body then stops streaming: it aborts the request. It is enabled by default for all providers, and `CLAUDE_ENABLE_STREAM_WATCHDOG=0` turns it off. Its timeout is `CLAUDE_STREAM_IDLE_TIMEOUT_MS`, whose default of `300000` is also its floor, because smaller values are clamped to that minimum.

*Around a subagent.* `CLAUDE_ASYNC_AGENT_STALL_TIMEOUT_MS` is the stall watchdog for subagents. Its default depends on the second timer. While the stream watchdog is on, the default equals `CLAUDE_STREAM_IDLE_TIMEOUT_MS` plus 5 minutes, which works out to `600000` unless the idle timeout has been raised. When the stream watchdog is off, the default is `600000`. Claude Code versions before v2.1.257 used `600000` in every case.